**Q: So I've got a document ID and I'd love to know which project it belongs to, how big it is, that sort of thing. What does the Claude Compliance API tell me without sending the whole text?**

Call `GET /v1/compliance/apps/projects/documents/{document_id}/metadata`, whose `DocumentMetadataResponse` object has eight fields:

```
id: string
claude_project_id: string
created_at: string
filename: string
md5: string
mime_type: "text/plain"
size_bytes: number
user: object or null
```

Your first question is answered by `claude_project_id`, the project the document belongs to, and your second by `size_bytes`, the content's size in bytes. You also get the document identifier, its creation timestamp, its filename, an MD5 hash of the content, the MIME type and information about the creator.